Asset-comps, a skill in Anthropic's anthropics/life-sciences repository, assigns roles to its data tools during enumeration of a drug's competitors. Licensed data, where the user has it, is the preferred starting point for pipeline and competitor data. The trial registry serves as the primary source, and ChEMBL handles target and mechanism enumeration. Web search fills gaps, using queries such as "[indication] discontinued program", "[target] trial terminated", "[indication] treatment guidelines", "[target] inhibitor pipeline" and "[indication] phase 3 pipeline [current year]".